# Git worktrees and background sessions in Claude Code

A background session in Claude Code is a full conversation that keeps running with no terminal attached. Agent view, opened with `claude agents` and in research preview, lists these sessions as rows. A session can work in a git worktree, which is an additional checkout linked to the same repository. Two releases changed the rules for editing, protecting and removing worktrees.

## Editing

Claude Code v2.1.251 addressed background sessions that have not moved into a worktree. It allowed Claude in such a session, and the subagents that Claude spawns there, to edit files inside a linked git worktree.

## Protection while the session runs

An ordinary conversation becomes a background session when the user presses `←` or runs `/background`. Before v2.1.248, that move released the `git worktree lock` on the session's worktree. Cleanup or `git worktree remove` could then remove the worktree while the session was still running in it. Version 2.1.248 made a session backgrounded in either way hold the lock on its worktree while it runs.

## Deletion

Version 2.1.248 also relaxed one refusal to delete a session. It let the delete succeed when two conditions both hold:

1. The worktree's commits are already on the local copy of the `origin` remote's default branch.
2. The main checkout has that branch checked out.

Earlier releases refused the delete in this situation with `has commits that are not pushed anywhere`, even though the commits were on that branch.